Midway through a credential change, the developer of a farm-equipment dealer's parts lookup is left with an extra container that won't authenticate. His Claude Enterprise MCP tunnel runs on Docker Compose, where switching the connect token briefly runs a second tunnel client. He started it from the deployment directory:

```bash
OLD=$(docker compose ps -aq tunnel-client)
docker compose up -d --no-deps --no-recreate --scale tunnel-client=2 tunnel-client
NEW=$(docker compose ps -aq tunnel-client | grep -v "$OLD")
```

Two checks for `relay authenticated` printed nothing, which means the second client must be removed. Recovery happens in the same shell, where `NEW` identifies that client. He reads the cause first and removes the container afterward:

```bash
docker logs "$NEW"
docker rm -f "$NEW"
```

The old tunnel client keeps serving in the meantime. His next steps are to restore the old token if needed, correct the cause, and repeat the switch.